Before storing any reply from Claude, a gardening-advice chat app strips it down to plain text for display. When a long web lookup on pest control stops partway, the developer plans to resend that cleaned text and hope the research picks up again.

The reply has `stop_reason: "pause_turn"`, which the Claude API returns when the server-side loop running tools such as web search hits its iteration limit. A paused response must return to the conversation without edits, as a new assistant message. The API finds its place from the trailing `server_tool_use` block, which a text-only copy would not contain.

Keep the cleanup for the screen, and send the full `response.content` back. In Python:

```python
messages.append({"role": "assistant", "content": response.content})
response = client.messages.create(
    model="claude-opus-5-6", max_tokens=16000, messages=messages, tools=tools
)
```

The server then carries on from the point of the pause. Once a response has a container, also pass `container=<last container.id>`.